An email reaches the support inbox of a small event-planning app: "I was told to contact you with the code `user_profile_already_linked`." The developer is puzzled, since the app never displays that code.

The instruction came from `auth.claude.com`. In Claude Platform OAuth linked billing (beta, on the Claude API), when the person's Claude organization is already connected through another of the app's user profiles, `auth.claude.com` asks them to contact the developer with this error code. That has already happened by the time the redirect URI receives `error=user_profile_already_linked`. For this cause, `error_description` starts `This organization already has an active connection`.

Support staff should expect such messages and recognize the code. Their first step is to look on the User profiles page (https://platform.claude.com/customers/user-profiles) for another profile of this customer that shows as **Linked**.